Customers of a home-repair help desk sometimes attach a photo of the broken part and sometimes only type a question. The developer wants the service to pick, while it is running, a Claude model that can look at pictures, without a hard-coded list of names.

This is a job for the Claude Models API, which reports what each model can do. It answers questions such as what a given model's context window is, whether a model supports vision, thinking or effort, and which models support a particular feature. An application can use those answers to select a model by capability at runtime. Vision appears as `image_input`, so in the Anthropic Python SDK the help desk can gather its candidates through the SDK client, `client`:

```python
vision_models = [m for m in client.models.list()
                 if m.capabilities and m.capabilities.image_input.supported]
```